`anthropic-skills` is a reserved name in Claude Code. Outside a plugin, a skill folder or command file doesn't load if its name is exactly `anthropic-skills` or begins with `anthropic-skills:`. A second naming rule covers characters: outside a plugin, a skill folder whose name holds a character such as a zero-width space or `<` doesn't load either. A skill folder here means the directory that contains a skill's `SKILL.md` file.